When a user adds a connector to Claude by URL and the address matches no listing in the Connectors Directory, Claude counts it as a custom connector for the purpose of embedded sites in MCP Apps. A connector that has a listing there is a directory connector. The category matters to developers who frame a website inside an MCP App view, because Claude uses separate rules for each type when deciding whether the site loads.